**I remember `/autofix-pr` in Claude Code failing with just an exit code and no explanation. Has that gotten any better?**

It has. Claude Code 2.1.273 (September 15, 2026) improved two `/autofix-pr` messages.

The first covered a failing `gh pr view` call. In place of the generic exit-code line, `/autofix-pr` showed the error from `gh` itself, which could be a sign-in, SAML or rate-limit problem.

The second covered GitHub webhook delivery. When delivery couldn't be set up for the pull request, the command said why, for example that no GitHub account was linked. Earlier versions had printed only a generic warning there. Anyone still seeing the bare exit-code line should check `claude --version` for a release older than 2.1.273.